`read_agent_ids` and `write_agent_ids` on a Compliance API `claude_artifact_sharing_updated` activity list the Claude agents, by `cagt_…` identifier, whose channel holds view or edit access to the artifact after the change. `previous_read_agent_ids` and `previous_write_agent_ids` show the state before it. The after-change lists reflect standing grants, so GET `/v1/compliance/activities` populates them on every sharing update for an artifact shared with agents, not only when an agent grant changed. Each list is empty when there are none.